Higher effort and a larger model are both levers for latency on the Claude API, and both cost money. Effort is the setting for how many tokens a Claude model spends, so raising it is a paid change, as is moving up to a bigger model. In either case the figure to track is what the change adds per task. That added amount counts against the cost limit set for the workload.